**I assumed the Crossword Puzzle Maker plugin for Claude only gives you the grid and clues, so I'd have to solve it myself to make an answer key. Is that right?**

No, the answers come with it. Crossword Puzzle Maker, Pagespool's plugin in the Claude marketplace, produces a printable sheet with three parts: the grid, the clues and the answers. The answers are placed on the last page. A teacher who asks Claude for a crossword on a list of words therefore gets the solution in the same document as the puzzle, and there is no need to work it out by hand.